# Post-incident review: objects from the wrong workspace

**Background.** Our team uses customer-owned storage from Enterprise Frontier Safeguards (EFS, beta), which stores a workspace's Sealed Safety Data in our own Amazon S3 bucket. Workspace A had been writing to that bucket for weeks. Workspace B had no bucket.

**What happened.** An engineer selected the same bucket for B, saw **Active** in **Storage destinations**, found fresh objects under `slab/`, and opened B to real traffic two minutes after saving.

**Why the evidence was weak.** **Active** can show before a change takes effect, so it says nothing about whether objects are arriving. New objects under `slab/` or `safeguards-data/slab/` are normally the confirmation, but not when another workspace already sends data to the bucket, and A did. The correct step was to ask the Anthropic account team before sending real traffic.

**Exposure.** A workspace's first bucket usually takes effect within 10 minutes, and it can take longer. Until it does, Sealed Safety Data might go to Anthropic-managed storage, even after a correct setup. Some of B's early data might have gone there.

**Actions.**

- For a bucket that no other workspace uses, the runbook now allows only test requests with no sensitive data until new objects arrive, plus 10 more minutes, because Anthropic's servers pick up the change at different times. With no new objects after 4 hours, we contact the account team.
- B will move to its own S3 bucket in a single save. That move isn't immediate either: new Sealed Safety Data can reach the old bucket for a while, although the move by itself sends no new data to Anthropic-managed storage. The old bucket and Anthropic's access to it stay in place.